A platform engineer named Tomás has been asked to help plan how his company will secure its self-directed AI software. He is unsure where to look, because he needs help both with the groundwork and with day-to-day defense against attacks that move quickly. Before spending an hour on a document, he wants to know what it covers.

The claude.com guide "Zero Trust for AI Agents" states its own scope. It says it will "show how to apply Zero Trust to agentic deployments while addressing current threat vectors." According to the guide, that coverage runs from establishing secure foundational capabilities through a tiered framework to running defensive operations "at the speed autonomous threats demand."

Those two ends line up with his two needs: the tiered framework addresses the foundations, and the material on defensive operations addresses ongoing defense. Tomás opens https://claude.com/resources/guides/zero-trust-for-ai-agents and starts reading.